Claude's authorization request gets no special treatment at validation: in connector sign-up with Claude (beta), your authorization server checks it like any other authorization request. The server then saves the request and the current time in the browser session, filed under a new random value. Carrying that value through your pages stops two open tabs from mixing. If logging in resets the session on your server, move the saved request into the new session.